Creating a fresh certificate authority (CA) for every install uses up a Claude Enterprise MCP tunnel's capacity quickly, because the tunnel has just two places for CAs and each new CA occupies one. When you issue the proxy's certificate yourself and the tunnel already has an active CA that you made for that purpose, keep using its `ca.crt`. You then neither create nor add a CA, but you still issue the server certificate and check it. This guidance belongs to the "Your own server certificate" option.